The operator of a community library's catalog manages everything with shell scripts and has no SDK installed. She wants an agent to look over new entries every Friday evening.

Claude Managed Agents offers scheduled deployments, which create a session on each firing of a cron schedule. She can create one over raw HTTP by sending a JSON body to the deployments endpoint:

```bash
curl -fsSL https://api.anthropic.com/v1/deployments \
  -H "x-api-key: $ANTHROPIC_API_KEY" \
  -H "anthropic-version: 2026-10-21" \
  -H "anthropic-beta: managed-agents-2026-04-01" \
  -H "content-type: application/json" \
  -d @- <<EOF
{
  "name": "Catalog review",
  "agent": "$AGENT_ID",
  "environment_id": "$ENVIRONMENT_ID",
  "async_tools": {"type": "enabled"},
  "initial_events": [
    {"type": "user.message", "content": [{"type": "text", "text": "Review new catalog entries."}]}
  ],
  "schedule": {
    "type": "cron",
    "expression": "0 20 * * 5",
    "timezone": "America/New_York"
  }
}
EOF
```

The feature is in beta, and without an SDK she supplies the `anthropic-beta` header herself, alongside the API key, version and content-type headers.